After a real-estate listing assistant gained a fallback Claude model, every failover returned a 400. The developer suspected that the earlier reasoning in the history was being refused and drafted code to strip it out.

Read the error text first. If it names the field, the 400 comes from request validation on the Claude API: the target model rejects the request's `thinking` configuration. It is not a binding failure, meaning a problem with how a `thinking` block's signature ties it to a model and a conversation. A block that the current model cannot read is dropped, not rejected.

The repair belongs in the request settings. Keep the same `messages`, thinking blocks included, and choose a `thinking` setting and message shapes that each model in the route accepts. Stripping the blocks would lose the reasoning for good when the conversation returns to the first model.